The OpenTelemetry Protocol (OTLP) decides where traces from the Claude API and the Anthropic SDK can go: any platform that accepts OTLP can receive them. A trace, in OpenTelemetry, is the full record of one request through a system. Anthropic names a set of partner platforms, such as Datadog, Honeycomb and Langfuse, but those names illustrate the options and do not close them off. A platform missing from the partner list still qualifies as long as it takes OTLP.